An online store is retiring last season's setup for its catalog-cleanup agent. Several long sessions are still working in it and should finish, but nobody should start new work there.

Archiving the environment does this in Claude Managed Agents (beta). An environment is the object that sessions reference, and ArchiveEnvironment makes it read-only. Existing sessions continue, while new sessions cannot reference it.

```
POST /v1/environments/{environment_id}/archive
anthropic-beta: managed-agents-2026-04-01
```

The Python and TypeScript method is `client.beta.environments.archive`; Go uses `client.Beta.Environments.Archive`. The step cannot be reversed: no unarchive operation exists, and archived is the terminal state. It is therefore unsuitable as a temporary off switch for a quiet month. Before archiving, the store should point the code that creates sessions at a different environment, because new sessions can no longer use the archived one.